**Q: Zoom Cobrowse SDK test isn't working. Where do I look first?**

That depends on the symptom. The get-started guide in the Zoom plugin of anthropics/knowledge-work-plugins pairs four test problems with fixes:

- If the SDK doesn't load, verify that the SDK Key in the CDN URL is correct.
- If the PIN doesn't show on the customer page, check the browser console for errors.
- If the agent can't connect, verify that the PIN is correct and that the session is still active.
- If the connection fails, check that HTTPS is being used, or a loopback host for development.

The PIN is the code that the customer shares with the support agent, who enters it to join the session.